**`Any file` scope and keys committed to `.claude/settings.json`**

`Any file` is a scope label in the Claude Code settings index. When a key carries some other scope, Claude Code may ignore it in a repository file, so committing it to the shared `.claude/settings.json` won't apply it for teammates who clone the project. A few such keys can still be switched off from a repository file, and the Scope line of each key's entry says when that's so. Within the `env` key, telemetry export variables never take effect from the shared file, except for a few off values.